`client.Messages.Batches.Get` fetches the current state of a Claude Message Batches API batch in the Anthropic Go SDK, and calling it in a loop is how a program polls for completion. The loop stops when `ProcessingStatus` equals `anthropic.MessageBatchProcessingStatusEnded`. Until then, `batch.RequestCounts.Processing` tells how many requests are still in progress, and the program sleeps between calls, here for 60 seconds.

```go
for {
    batch, err = client.Messages.Batches.Get(ctx, batch.ID, anthropic.MessageBatchGetParams{})
    if err != nil {
        log.Fatal(err)
    }
    if batch.ProcessingStatus == anthropic.MessageBatchProcessingStatusEnded {
        break
    }
    fmt.Println("processing:", batch.RequestCounts.Processing)
    time.Sleep(60 * time.Second)
}
```